**Q: Which Console switch hides the Continue with Claude prompt on our published connector? New sign-ups broke when I tried it from the listing.**

The route is Anthropic support, not a setting of your own. When a test from your live listing fails, ask support to turn off the **Continue with Claude** dialog box, the sign-up prompt that Claude shows to people who add your connector, while you fix the cause. Turning it off takes about 2 hours, so send the request promptly. Showing the dialog box to testers only isn't an option either: after Anthropic turns it on, you can't limit who sees it that way. Signing in with Claude is in beta, so this behavior can change.